People can find themselves unable to sign in to Claude or Claude Console if their organization deletes its single sign-on (SSO) connection while SSO is still enforced; the block can last until the change takes effect. The order of operations prevents this. On Team plans, Enterprise plans and Console organizations, enforcement comes off first and the connection is deleted second. The enforcement settings to disable are the two toggles named **Require SSO for Claude** and **Require SSO for Console**.